**Q: I keep seeing "The L Suite" attached to the TopCounsel plugin for Claude. I assumed it was a network of law firms promoting themselves. Have I got that right?**

No, The L Suite's members sit on the client side. The L Suite, which makes the TopCounsel plugin in the Claude marketplace, describes itself as "the leading community of 5000+ inhouse counsel." In-house counsel are lawyers employed within a company, as opposed to outside counsel, the external lawyers a company hires. Both the word "leading" and the 5000+ figure are The L Suite's own description. The community's insights and rankings are what TopCounsel uses to recommend outside counsel for a specific matter.